The "Quiet customers" table in the review-reputation skill's example report, from Anthropic's small-business plugin, is ranked by lifetime spend. Its columns are Customer, Normal, Current gap, Lifetime and Note. "Normal" is the customer's rhythm, defined as that customer's own median gap between jobs, which keeps annual customers off the list. One row in the Okonkwo Mechanical sample shows M. Alvarez with a normal gap of 6 weeks, a current gap of 5 months and USD 4,300 in lifetime spend.